In 10 years, large language models (LLMs) will write the majority of code and individuals won't write software, according to a prediction quoted in an Anthropic customer case study. Humans who connect their product to the outside world would guide those models or collaborate with them. The forecast was stated as Graphite's belief by its co-founder Tomas Reimers, whose company uses Claude for AI code review.